A chief technology officer hears two engineers describe what sound like the same way to run Claude agents on AWS, under two different names. He asks what actually separates them.

AWS customers can run Claude Managed Agents, Anthropic's APIs for building and deploying agents, in two ways. Anthropic says the difference is who operates the service and processes the data:

- Claude Managed Agents for Amazon Bedrock, announced in public preview, is operated by AWS.
- Claude Managed Agents on Claude Platform on AWS is operated by Anthropic, which also processes the data.

Anthropic calls the Bedrock option the right fit for enterprises that need AWS as their data processor or want inference, the running of the model, kept in a supported geography. If either condition describes his company, Anthropic's guidance points to Bedrock. The other option suits teams that want the full Claude Platform.